# Unfinished turns in the Claude API: `pause_turn` and `tool_use`

A server tool, such as web search or web fetch, is run by the Claude API itself and shows up in a response as a `server_tool_use` block. A client tool is run by the developer's code and shows up as a `tool_use` block. Two stop reasons can leave a server tool call unfinished, and each has its own way forward.

The first is `pause_turn`, which the API might return when its server-side loop runs long. The paused content can end in a `server_tool_use` block that has not run, yet no client `tool_use` block is ever outstanding. With nothing for the application to answer, it re-sends the assistant content unchanged and with the same tools. A request that enables Resumable Messages (beta) continues with the resumption token instead.

The second is `tool_use`. Whenever a client call is waiting, this is the stop reason, even if a server call sits beside it without a result. The application returns the response as an assistant message and adds a new user message that holds the client `tool_result` blocks.

The two paths meet at one point: the pending server tool runs at the start of the next request. After a mixed turn in which Claude called the server tool directly, the next response opens with the deferred result, for example `web_fetch_tool_result`. New content and a fresh `stop_reason`, such as `end_turn`, come after it. Programmatic tool calling is a different case, because there the results resume code that has already started.

A turn made up only of server tool calls asks for no `tool_result` blocks at all, since its result blocks normally arrive in the same response. If such a turn comes back suspended, for example with `pause_turn`, it is re-sent as-is.